**List Workspace Members (Claude API, beta)**

List Workspace Members is one of the Claude API's beta organization endpoints. It lists the members of a workspace, and it is called with the GET method:

```
GET /v1/organizations/workspaces/{workspace_id}/members
```

The path has a single placeholder, `{workspace_id}`, which is replaced with the ID of the workspace in question. It ends at `/members`, with no user ID after it.